**Q: Several of us will manage the Claude apps gateway's AWS Terraform. Where should the state go so we don't step on each other?**

The README for `examples/gateway/aws/terraform` in anthropics/claude-code recommends remote state for teams, so that state is shared, locked and kept out of git. The state holds secrets and should never be committed. Add a `backend.tf` with an S3 backend:

```hcl
# backend.tf
terraform {
  backend "s3" {
    bucket       = "<your-tf-state-bucket>"
    key          = "claude-gateway/ecs"
    region       = "us-east-1"
    use_lockfile = true # S3-native locking (Terraform >= 1.10); or set dynamodb_table
  }
}
```

The `use_lockfile = true` line turns on S3-native locking, which requires Terraform 1.10 or later. The alternative for locking is to set `dynamodb_table` instead.